**Nonprofit and contractor profiles compared in the grant-rfp-writer skill**

Anthropic's Small Business plugin has a grant-rfp-writer skill that builds an organization profile, a reusable record of the applicant. The skill distinguishes two shapes of organization and gives a made-up example of each.

| | Nonprofit | Contractor |
|---|---|---|
| Made-up example | Riverbend Literacy Council, a four-person nonprofit running adult reading programs | Okonkwo Mechanical, bidding public-facility HVAC work |
| Profile is heavy on | Program outcomes, 501(c)(3) status, board composition, audit, foundation relationships | NAICS codes, bonding capacity, past performance on comparable contracts, licensed staff, set-aside certifications |
| Material that wins | Outcome data and a credible theory of change | Past performance on similar-size, similar-scope jobs |
| Usual hard stops | Eligibility and geography | Past performance thresholds and bonding |

The last row concerns the go/no-go, the decision on whether to pursue an opportunity. The skill says this decision differs sharply between the two types, and that the profile should be built knowing which type the organization is, since that determines which checks kill a bid fastest.

Several of the items in the table come from the profile's general field groups. Capacity fields record annual budget or revenue, staff count, service area, bonding capacity, insurance limits and carriers, audit status with the latest audit date, the indirect cost rate and whether it is federally negotiated, and accounting system adequacy where a funder tests it. Program fields pair each program area with outcome data: who is served, how many, over what period and with what results, given as real numbers with real sources. People fields list key staff with their actual credentials, degrees, licenses and years of experience, and add board composition where funders ask for it.